**Test plan: a response handler for Claude adaptive thinking (Python SDK)**

*Unit under test.* The function below sends a Claude Messages API request with adaptive thinking, the mode in which Claude determines for each request whether to think and for how long. The call carries no token budget for thinking, because adaptive thinking leaves that decision to Claude.

```python
def ask(prompt):
    client = anthropic.Anthropic()
    response = client.messages.create(
        model="claude-opus-5-6",
        max_tokens=16000,
        thinking={"type": "adaptive"},
        messages=[{"role": "user", "content": prompt}],
    )
    for block in response.content:
        if block.type == "text":
            print(block.text)
```

*Case 1: no thinking block.* Feed the printing loop a response that holds only text. A factual question can come back this way. The answer must still print.

*Case 2: thinking block present.* Feed it a response that has thinking as well as text, as a multistep problem produces. Only the text may print, which the check on `block.type` ensures.

*Case 3: both shapes in one conversation.* Follow case 2 with case 1. The choice to think is made anew on each request, so an earlier response does not fix the shape of the next one.

*Case 4: tool loop.* If the handler is reused in an agent, cover three sequences: thinking before the first tool call, thinking after a later tool result, and a loop with no thinking anywhere. All three are valid.

*Assertion to reject.* A test must never require a thinking block on the grounds that effort is set high. Effort is the setting that changes how often and how deeply Claude thinks, and none of its levels guarantees a block.

*Traffic mix.* Sample both routine and hard prompts. Adaptive thinking is meant to keep the first kind fast and give the second kind the reasoning it needs, including in agent work where the need shifts between steps.